**Q: Multi-page report with a title, headings and page breaks in reportlab. What pattern does Anthropic's `pdf` skill follow?**

The `pdf` skill in the anthropics/skills repository uses `reportlab.platypus`. It creates a `SimpleDocTemplate` for the output file and fills a list named `story` with `Paragraph` (styled text), `Spacer` (blank space) and `PageBreak` objects. Styles such as 'Title', 'Normal' and 'Heading1' come from `getSampleStyleSheet()` in `reportlab.lib.styles`. Calling `doc.build(story)` at the end produces the PDF.

```python
from reportlab.lib.pagesizes import letter
from reportlab.platypus import SimpleDocTemplate, Paragraph, Spacer, PageBreak
from reportlab.lib.styles import getSampleStyleSheet

doc = SimpleDocTemplate("report.pdf", pagesize=letter)
styles = getSampleStyleSheet()
story = []

title = Paragraph("Report Title", styles['Title'])
story.append(title)
story.append(Spacer(1, 12))

body = Paragraph("This is the body of the report. " * 20, styles['Normal'])
story.append(body)
story.append(PageBreak())

story.append(Paragraph("Page 2", styles['Heading1']))
story.append(Paragraph("Content for page 2", styles['Normal']))

doc.build(story)
```